**New to Node here. Could someone show a complete example of pulling a file from the Claude Files API and saving it to my disk with TypeScript?**

It takes three steps: request the file by its ID, turn the response's content into a `Buffer`, and write that buffer to a path.

```typescript
import Anthropic from "@anthropic-ai/sdk";
import fs from "fs";

const client = new Anthropic();

const response = await client.files.download("file_011CNha8iCJcU1wXNR6q4V8w");
const content = Buffer.from(await response.arrayBuffer());
await fs.promises.writeFile("output.txt", content);
```

The string starting with `file_` is a sample file ID, so substitute your own, and change `output.txt` to the path you want. Install version 0.119.0 or later of `@anthropic-ai/sdk`. No beta header is required for `client.files`.